Atlassian is a large software company based in Australia. It makes the software that teams use to plan, build and ship work together, including Jira, Confluence and more than 20 other products, and over 350,000 customers worldwide use them. According to Anthropic's case study on the company, AI is now built into everything Atlassian ships, and Claude handles the most complex and long-running of that AI work. The platform that carries the work was built with Google Cloud.